A marketing manager keeps asking her developer why the agent's campaign brief went back for another round. He has been comparing drafts by eye to work out what the grader disliked.

Claude Managed Agents (beta API) supplies the reason directly. The session object, the shape returned by Create Session (`POST /v1/sessions`), has an `outcome_evaluations` array with one entry per defined outcome. Each entry's `explanation` is the grader's verdict text from the most recent evaluation. Its content depends on the verdict:

- For `satisfied`, it explains why the criteria are met.
- For `needs_revision`, an intermediate verdict, it says what is missing.
- For `failed`, it says why the outcome is unrecoverable.

He can display this text beside the draft. The field can be null, so the display needs a fallback, and it reflects only the latest evaluation, not earlier rounds.